**Q: What do I get back from `resolveSettings()` in the TypeScript Agent SDK? Only the final config, or the raw pieces too?**

Both. `resolveSettings()` from `@anthropic-ai/claude-agent-sdk` resolves to a `ResolvedSettings` object with three properties:

- `effective` is the merged `Settings` object, after all enabled sources are applied in precedence order.
- `provenance` tells you, for each top-level key in `effective`, which source supplied the value.
- `sources` is an array of per-source raw settings shaped `{ source, settings, path?, policyOrigin? }`, ordered from lowest to highest precedence.

The function is alpha, so its API may change before stabilization. Its snapshot can also differ from a live `query()` session: it doesn't execute an admin-configured `policyHelper`, it doesn't fetch server-managed settings unless you pass `options.serverManagedSettings`, and it returns `permissions.defaultMode` as-is from every tier.